**MCP server log notification: which fields are mandatory?**

Two are: `level` and `data`. In the Model Context Protocol (MCP), the params of a `notifications/message` log notification have the type `LoggingMessageNotificationParams`:

```ts
interface LoggingMessageNotificationParams {
  _meta?: NotificationMetaObject;
  level: LoggingLevel;
  logger?: string;
  data: unknown;
}
```

The `level` field, typed `LoggingLevel`, gives the severity of the message, and `data` holds what is being logged. You may add `logger`, a string naming the logger that issued the message (such as `"database"`), and `_meta`, but neither is needed. This params type is deprecated as of protocol version 2026-07-28, along with the notification that uses it.